**A session stopped right after a big input**

When a self-hosted Claude Managed Agents session ends soon after new content enters it, look at how much content that was. Input that doesn't fit the model's context window is the risk, and the consequence can be the end of the session itself. Two kinds of content carry this risk: documents and search results. Trim or narrow them so they fit before they reach the model.